Idris is reproducing a tutorial's ingestion step and needs both the description that Claude writes for each chunk and the token counts for that call. `ContextualVectorDB.situate_context` in the Claude Cookbook guide "Enhancing RAG with Contextual Retrieval" returns the two together. The tutorial dates from September 13, 2024, and its Python call includes a prompt caching beta header:

```python
response = self.anthropic_client.messages.create(
    model=MODEL_NAME,
    max_tokens=1000,
    temperature=0.0,
    messages=messages,
    extra_headers={"anthropic-beta": "prompt-caching-2024-07-31"},
)
return response.content[0].text, response.usage
```

`MODEL_NAME` is a variable holding the chosen Claude model. Here `messages` stands for the list that the guide writes inline, one user message with the full document marked `"cache_control": {"type": "ephemeral"}` followed by the chunk prompt. Idris unpacks the result as `contextualized_text, usage`, embeds the text with its chunk, and adds the `usage` figures to his running totals.